While cleaning up a language-learning app's backend, a developer finds an oddly dated string, `interleaved-thinking-2025-05-14`, attached to Messages API requests. Nobody remembers its purpose, and the developer is tempted to delete it. The app's quiz builder uses Claude Opus 4.5 with a dictionary tool.

The string is a beta header. On Claude Platform, beta headers give access to experimental features and new model capabilities before they become part of the standard API. This one opens interleaved thinking, which lets the model reason about a tool result before its next call or answer.

Whether it can go depends on the model. Claude Opus 4.5 and Claude Haiku 4.5 interleave only with the deprecated extended thinking plus this beta, so the quiz builder keeps it. If the app moves to Claude Opus 5.5, where interleaved thinking is on by default as part of adaptive thinking, the header is no longer required.